**Reply to a colleague who wants to start tuning prompts today**

You asked whether we can begin hill-climbing the Claude-powered invoice assistant, meaning a loop of running an eval, reading the failures and editing the app. What we have now is a spreadsheet of prompts that people paste in by hand, and that is not enough.

The `/claude-api hillclimb` flow expects an eval script: something we can launch from the command line, which sends a fixed set of prompts through the app and prints a score. We also have to be able to state the precise command and the location of its per-case output.

I suggest this order.

First, search the repository. Someone may already have written a runner or a wrapper for this flow. If it saves the transcript, `model`, `usage` and grades for each case, we should use it and not build another.

Second, if the search turns one up, run it once. That single run tells us whether it works and what its output looks like. A recent results file would serve the same purpose if we have one.

Third, if the search finds nothing, we stop. Changing prompts without an eval amounts to editing and hoping. The route in that case is `/claude-api build-eval`, and we come back to hill-climbing only when that flow has given us two things: a script and a baseline number. A script with no baseline does not clear the bar.

Tell me what the search finds and we can pick the branch.